An online pharmacy generates thousands of product descriptions overnight through a Claude API batch. The report says everything succeeded, yet some listings go live blank or cut short. The import script trusts the success flag alone.

In a batch, a refused request is not counted as an error. Its result has `result.type: "succeeded"`, and the refusal shows one level down: the message has `stop_reason: "refusal"`. That message also carries the same `stop_details` object as a refusal outside a batch, including `category` for code and `explanation` for display.

The script needs a second test. For each succeeded result, it reads the message's `stop_reason`, and when the value is `"refusal"` it discards any partial content and sets the item aside. Because `stop_details` is the same object, the handler the team already uses for real-time refusals can read it.